An empty search result can lead a user to conclude that an event never took place. To prevent that reading, one government open data service says that it answers an unmatched query by stating that nothing was found within the collected range, and that its results show the span of dates really held. This is how the Claude marketplace listing for Twinkle Hub describes its coverage reporting.